**Which currency an agent session's spend cap uses**

US dollars are the only currency in which a Claude Managed Agents (beta) session can be capped. The session budget, an optional hard spend ceiling, still states the currency explicitly as an ISO-4217 code in capital letters, so the value to send is `USD`. That code belongs in the `currency` field of `max_list_cost`, as in this 50-cent cap:

```python
max_list_cost = {"amount": "50", "currency": "USD"}
```